Turning on Anthropic's codebase vulnerability scanning for Claude Enterprise is something an admin can do, and the place to do it is the admin console. The steps for setup are laid out in a getting started guide. The product enabled this way, available in public beta and running its scans on Claude Mythos 5.1, is Claude Security.